**Chasing repeatable answers and getting rejections instead**

An invoice-sorting service wants the same invoice to land in the same category every time. Its developer tries the familiar trick of turning randomness down, adding `temperature` to each Claude API call to Claude Sonnet 5. Every call now fails. He swaps in `top_p`, then `top_k`, and sees the same failure.

All three are sampling parameters, and Claude Sonnet 5 (`claude-sonnet-5`) does not accept them. A request that sets `temperature`, `top_p`, or `top_k` returns a 400 error, so trading one for another cannot help.

The fix is to leave all three fields out of the request body. It is worth searching shared helper code and default settings too, because a wrapper that quietly adds any one of them makes Claude Sonnet 5 return the same 400 error.